**`roleHasScope(role, requiredScope)`**

`roleHasScope` is an example function for a developer's own backend in the Zoom plugin's authorization-patterns reference. It looks the role up in `ROLES`, an object mapping role names to scope lists, and returns false when the role is unknown. It returns true if any of the role's scopes equals `requiredScope`, or ends in `:admin` and equals it once `:admin` is removed.

```javascript
function roleHasScope(role, requiredScope) {
  const roleConfig = ROLES[role];
  if (!roleConfig) return false;
  
  return roleConfig.scopes.some(scope => {
    // Exact match
    if (scope === requiredScope) return true;
    
    // Admin scope covers non-admin version
    // e.g., meeting:read:admin covers meeting:read
    if (scope.endsWith(':admin')) {
      const baseScope = scope.replace(':admin', '');
      if (baseScope === requiredScope) return true;
    }
    
    return false;
  });
}
```